A tooling developer is writing a restart script for his company's Claude Code session hosts. His plan is to branch on the exit status: give up for bad configuration, retry for network trouble.

That plan doesn't work with a runner in a Claude Code self-hosted environment (public beta, Team and Enterprise plans). The runner doesn't set aside an exit code for errors that repeat on every start. It exits with the same code for a configuration error, such as an unsupported combination of flags, and for a failure that can clear by itself, such as the API staying unreachable through the runner's own retries.

His script should base the decision to wait longer on how soon the runner exited after starting. To learn why it stopped, someone reads the runner's output, looking for the `[runner:fatal]` or `error:` line.